A query filter on Ethereum in TRES Finance is written in lowercase, `asset(platform: "ethereum")`, yet the same chain comes back from queries in uppercase. Mutation inputs also use the uppercase form, as an enum: a rollup rule, which consolidates repetitive sub-transactions, is created with `rule.platform: ETHEREUM`. This split between lowercase filters and uppercase inputs and results is the platform casing convention of the TRES Finance GraphQL API, noted in the tres-rollup-rules skill of the TRES Finance plugin for Claude Code.